**Q: I finished our design system in Claude Design, but my teammates' new projects still come out in the default look. Isn't it shared as soon as it's generated?**

There's one more step: publishing. In standalone Claude Design at claude.ai/design, turn on the design system's "Published" toggle when you're happy with it. After publishing, projects created from the Claude Design home screen in your organization use your design system (your colors, typography, components, and layout patterns) instead of the default. On Team and Enterprise plans, an owner may limit who can publish. Design systems are in beta on Pro, Max, Team, and Enterprise plans.